Each kind of failed Claude API call can be handled separately in Python, because the Anthropic SDK maps the cause to an exception class. A wrong model or endpoint raises `anthropic.NotFoundError`. An invalid key raises `anthropic.AuthenticationError`, whereas a key missing the needed permissions raises `anthropic.PermissionDeniedError`. Network trouble surfaces as `anthropic.APIConnectionError`, and hitting a rate limit as `anthropic.RateLimitError`. A bad request becomes `anthropic.BadRequestError`, whose `message` attribute explains the problem.

```python
try:
    response = client.messages.create(...)
except anthropic.NotFoundError:
    print("Invalid model or endpoint")
except anthropic.APIConnectionError:
    print("Network error. Check internet connection.")
```